An online bookshop handles about 10,000 returns-and-orders chats a month on Claude Opus 5, and finance wants the bill lower without a visible drop in resolved cases.

The Claude API skill's `hillclimb` command searches effort, model and prompt changes against an evaluation set, and Anthropic's first search on tau2-bench retail resembles this workload. With prompt caching already on, it began at Claude Opus 5 with default effort, costing $0.142 USD per task and passing 76.0%. It ended at Claude Sonnet 5 with `low` effort plus one cost-neutral prompt edit, at $0.055 USD and 74.3%. That is 61% cheaper, inside a 2-point pass-rate band fixed beforehand, though only by 0.14 of a task. Counting just the agent's tokens, without the simulated user, 10,000 monthly conversations went from roughly $1,350 USD to $470 USD. The bookshop should test on its own chats.